**Nobody on our side ever named a cost limit per task, yet the latency report for our Claude API app lists an option as "not tried: above your cost limit". What else should that row say?**

Two more things belong in it. In a measured latency search, which weighs many changes to a Claude API workload on an eval, an options-table row skipped for cost includes the price of that lever. And where the limit is the default, not a figure the user named, the row also says that no extra cost was agreed.

Your case is the second one, so the entry needs both the price and that statement. Approving a budget for measuring is a separate decision: that budget covers the search itself and is not a cost limit per task.